**Does Legacy ZDR run the same cross-request misuse detection that EFS does?**

It doesn't. Legacy ZDR is Zero Data Retention (ZDR) with real-time safeguards but without automated safety monitoring, the automated systems that look for patterns of misuse across many requests. Under Legacy ZDR, Anthropic doesn't store prompts or responses after the API response is returned, with an exception where storage is needed to comply with law or combat misuse.

Enterprise Frontier Safeguards (EFS, in beta) is also ZDR, for eligible organizations that use Claude's most capable models, but it includes automated safety monitoring. With EFS, the monitoring analyzes data stored in your cloud account, and your team reviews any findings.